**GetCredential compared with GetVault**

GetCredential and GetVault are the two single-item reads for secret storage in Claude Managed Agents (beta), and they answer about different things. GetCredential gets the metadata of one credential, an individual secret in a vault. GetVault gets the details of the vault, the container that holds the credentials.

```
GET /v1/vaults/{vault_id}/credentials/{credential_id}   GetCredential
GET /v1/vaults/{vault_id}                               GetVault
```